Scanned diagrams and written specifications can go into the same model when it takes both images and text as input, though the answer comes back as text only. One legacy Opus model works this way with a 1M-token context window. Its training data runs to August 2025, while its most extensive and reliable knowledge extends through May 2025. That model is Claude Opus 4.6.